**Redacting one entry in a memory's history on Amazon Bedrock**

A memory on Amazon Bedrock builds up a history, with one entry, called a memory version, for each change. To redact a particular entry in that history, send a POST request to the version's path with `/redact` at the end:

```
POST /anthropic/v1/memory_stores/{memory_store_id}/memory_versions/{memory_version_id}/redact
```

This operation belongs to the beta part of the Claude API on Amazon Bedrock, where it is named Redact a Memory Version.